When a function is reworked, the other files that refer to it may need matching changes. Handling both parts, the refactor itself and the update to each file that references the function, is something Claude Code can do. Anthropic's agentic coding tool makes project-wide edits, changing the files itself instead of leaving you to copy code into each location.